**A Claude Code plugin that loads without a cache copy**

Not every Claude Code plugin runs from a cached copy, even though installed plugin versions are kept in `~/.claude/plugins`. Some are loaded straight from the directory where their source files live, which is called loading in place. One case that gets this treatment is a plugin whose marketplace you added from a local path and whose entry there is a relative path.